A fitness coaching app's agents keep running notes about each member's training plan, and the developer fears losing the latest ones during an upgrade. His habit with other services is to switch off the central server first so that nothing new comes in.

For self-hosted Claude Managed Agents, the order is the reverse. Sandboxes must stop while the server is still running. If the server is already down, they lose any memory store files that they haven't saved, and that's where these notes live.

He stops clients from sending messages, lets sessions finish, and stops the sandboxes. On Kubernetes, the servers stop last. On Docker Compose, the rest of the stack stays up because the backup needs its database. Stopping running work is the point where the maintenance window starts.